# Worked Example: Reusing One Request Body for Claude on Google Cloud (Anthropic Managed)

An engineer has a Claude Messages API body that was written for Amazon Bedrock and now wants to send it through Google Cloud (Anthropic managed) with curl.

**The body.** The examples for Amazon Bedrock, Claude Platform on AWS and Google Cloud (Anthropic managed) share every field except the model ID. The engineer therefore removes the Bedrock prefix, turning `anthropic.claude-opus-5-5` into `claude-opus-5-5`, the same unprefixed ID that the Claude Platform on AWS example uses. The result is saved as `body.json`:

```json
{
  "max_tokens": 1024,
  "messages": [{"content": "Hello, world", "role": "user"}],
  "model": "claude-opus-5-5",
  "stream": false,
  "system": [{"text": "Today's date is 2024-06-01.", "type": "text"}],
  "thinking": {"type": "adaptive"},
  "tools": [{
    "input_schema": {
      "type": "object",
      "properties": {
        "location": {"description": "The city and state, e.g. San Francisco, CA", "type": "string"},
        "unit": {"description": "Unit for the output - one of (celsius, fahrenheit)", "type": "string"}
      },
      "required": ["location"]
    },
    "name": "name"
  }]
}
```

Nothing else was edited: `system` remains an array of text blocks, `thinking` remains adaptive, streaming stays off, and the tool keeps its `name` and `input_schema`.

**The request.** The address embeds the Google Cloud project and the workspace ID, with `global` as the location. A bearer token printed by `gcloud` takes the place of the AWS signing options.

```bash
curl https://claude.googleapis.com/v1/projects/$ANTHROPIC_GOOGLE_CLOUD_PROJECT/locations/global/workspaces/$ANTHROPIC_GOOGLE_CLOUD_WORKSPACE_ID/invoke/v1/messages \
    -H 'Content-Type: application/json' \
    -H 'anthropic-version: 2026-10-21' \
    -H "Authorization: Bearer $(gcloud auth application-default print-access-token)" \
    --max-time 600 \
    -d @body.json
```

The `--max-time 600` option also carries over, since all three platforms' examples set it. No workspace header appears in this call, because `$ANTHROPIC_GOOGLE_CLOUD_WORKSPACE_ID` is already in the URL path.